Kofi leads operations at a car dealership and wants a report of text conversations, sometimes for a single salesperson and sometimes for the whole account. His developer asks whether the two views call for different permissions.

They use the same scope name. According to `granular-scopes.md`, the Zoom plugin for Claude's table of granular OAuth scopes (the permission string each Zoom API endpoint lists), the Zoom Phone endpoints "Get user's SMS sessions" and "Get account's SMS sessions" both use `phone:read:list_sms_sessions`. Both endpoints list it unsuffixed, as `:admin` and as `:master`:

```
phone:read:list_sms_sessions
phone:read:list_sms_sessions:admin
phone:read:list_sms_sessions:master
```

This is a different scope from `phone:read:sms_session`, which is listed for "List user's SMS sessions in descending order", so the developer should match the scope to the exact endpoint being called.